**First settings for a weather dashboard's coding agent**

Tickets for a weather station dashboard come in two sizes. Most are precise ("add a wind gust column to this table"), and a few are sprawling ("replace the charting layer"). A developer wiring Claude Sonnet 5.5 into an agent that edits files and runs commands needs starting values.

Effort, the control for how much the model thinks, should follow the ticket. For agentic coding and multistep tool use, Claude Sonnet 5.5 starts at `medium` on well-specified tasks and moves to `high` for harder or longer ones. The column gets `medium`, and the charting replacement gets `high`.

The output limit matters as well, because thinking counts toward `max_tokens`. For agentic coding, set it to 128,000, the model's maximum, and stream the response:

```json
"max_tokens": 128000
```